# Questions about the Config page and the Claude Code switch in Claude for Government

Claude Code is in early access in Claude for Government. Its **Claude Code** switch, under Product availability on the **Config** page, is off by default, and it can be off at the tenant, organization, or directory group level.

**What does a user see when the switch is off before they start?**
Claude Code exits at launch or just after sign-in with:

```text
Cloud gateway <address> refused managed settings for this account (403): Claude Code may not be enabled for your organization
```

Turn the switch on at the level that applies to the user, then have the user start Claude Code again.

**How do I find which level is responsible?**
Open **Compare config across levels** on the **Config** page. It shows whether the tenant, the organization, or a directory group turns the switch off.

**The tenant level is blocking it. Must I turn it on there?**
No. Choosing **Reset to default** at the tenant level is an alternative that lets each organization's own switch decide.

**What if someone turns it off while people are working?**
Every request in the running session fails with a 403 error reading `Claude Code is not turned on for your organization`. Switch it back on at the level where it was turned off, and the next request succeeds.

**How can I tell that my other Config choices reach the command-line tool?**
Use a test organization. Change a single visible setting under Claude Code on the **Config** page, begin a new Claude Code session as one of that organization's members, and check for the effect.